**The customer-owned storage check in a catch-up**

The customer-owned storage check finds bucket problems that organization webhooks (Claude API, beta) didn't deliver to you. List your buckets, and inspect each one that Anthropic's daily check covers:

| Finding | Action |
| --- | --- |
| `status.healthy` is `false` | Follow the steps for responding to a storage event, which begin with telling your Anthropic account team at once |
| `status.last_checked_at` is more than 2 days old | Tell your Anthropic account team |